**What listeners are for in the email-agent demo**

Listeners are the event-driven TypeScript scripts of the email-agent demo in Anthropic's claude-agent-sdk-demos repository. They serve five purposes:

- They proactively monitor for important emails, such as urgent messages from a boss.
- They respond to events automatically, for example by archiving newsletters or sending notifications.
- They create custom workflows that are triggered by email patterns.
- They provide scheduled, time-based actions such as daily summaries.
- They enable complex conditional logic for email handling.